**Q: Say my always-on agent needs approval mid-task and the user is away for hours. Does everything just hang?**

It doesn't have to. Anthropic's "Building always-on agents" guide borrows a pattern from Claude Code, where a hook can defer a tool call and wait for user input. When a call is deferred, the run ends and the session (the transcript) is saved mid-call. The request is shown to the user, for example through an interactive card built with MCP Apps. Their answer returns as an event in the event inbox, the durable list that triggers runs, and that event starts a new run that resumes the saved session with the user's input. Meanwhile the worker that reads the inbox can pick up other events, so the agent isn't blocked.